Every user who signs in to Tomás's recipe-database MCP server is turned away a moment later. The login succeeds, the token is fresh, and no error appears anywhere. When his server asks the login service about the token, the answer is simply that it is inactive.

Tomás's Model Context Protocol (MCP) server is using token introspection (RFC 7662), in which it calls the authorization server's introspection endpoint to validate an opaque token. For that call, the MCP server needs its own credentials at the authorization server. Those credentials also need permission to introspect tokens issued for this MCP server.

A missing permission can be hard to spot, because the authorization server might report valid tokens as inactive instead of returning an error. Tomás should confirm that his MCP server has credentials there and that they carry the introspection permission.